The Abency plugin for Claude names two audiences in its marketplace listing: agencies and community managers. It describes itself in Spanish as "Pensado para agencias y community managers que quieren operar más rápido desde Claude", meaning that it is designed for those users when they want to operate faster from Claude. Abency links Claude to a marketing agency and lets that agency's brands be handled in natural language.